**I have two borderline results from a Claude cost search. One edit behaved as predicted but saved nothing, and another saved money for reasons I can't explain. Which do I keep?**

Reject both. A cost tie with the right mechanism is an edit that didn't bite: the predicted behavior showed up, but the candidate is not cheaper, so it fails the cost margin gate. A cost win with the wrong mechanism is an unexplained confound, and it will not survive contact with production. It fails the mechanism gate, which requires the predicted cause to appear in the measurements. Adoption in a Claude cost-reduction search needs quality, cost margin and mechanism to pass together.